A password or a bank, card, or government ID number can still appear on your iPhone or iPad widget if it is part of text coming from a connected app (a connector). That remains possible even though Claude is told to keep such values out of the widgets it builds. The caution applies to custom Home Screen widgets in Claude for iOS, a beta feature for Pro, Max, and Ultra subscribers.